The README of Anthropic's Explanatory Output Style plugin for Claude Code sets a limit on the SessionStart hook pattern that the plugin uses. Output styles that involve tasks besides software development, it says, are better expressed as subagents, not as SessionStart hooks. It describes the difference between the two mechanisms this way: "Subagents change the system prompt while SessionStart hooks add to the default system prompt."